The `statusLine` setting in Claude Code's `settings.json` shows a status line below the prompt. In the configuration here, `type` is `"command"`, `command` is a `jq` expression and `padding` is `2`. The expression prints `.model.display_name` in square brackets, followed by `.context_window.used_percentage`, so the line shows the model name and how much of the context is used.

```json
{
  "statusLine": {
    "type": "command",
    "command": "jq -r '\"[\\(.model.display_name)] \\(.context_window.used_percentage // 0)% context\"'",
    "padding": 2
  }
}
```